The List operation of the Claude Platform Files API narrows to a single Claude Managed Agents session when it receives two things: the `scope_id` filter for that session and the Managed Agents beta, `managed-agents-2026-04-01`, in the `betas` array. The results then cover only the files that the session wrote to `/mnt/session/outputs/`. In the TypeScript SDK the call is:

```ts
const outputs = await client.beta.files.list({
  scope_id,
  betas: ["managed-agents-2026-04-01"],
});
```

Over HTTP, the same operation is `GET /v1/files?scope_id=...`. Leaving the filter off changes the result to all files uploaded to the account.